Anthropic's Claude for small business page carries customer testimonials with specific results. One customer said, "We got about $180,000 back in shipping overcharges." Another said Cowork was saving them over 21 hours a week. A third said what used to take 120 hours now takes five minutes with Claude Code. A fourth said dashboards that would take weeks or months can now be built in a day or two. The Chief of Minds testimonial said work that took its team two days is now turned around in hours, with the same quality its partners expect.